A type checker that rejects a Claude Managed Agents (beta) dynamic workflow configuration may be pointing at an SDK release that predates the feature. Adding a cast or suppressing the error is the wrong response, whether the complaint concerns the agent's configuration or its workflow events. Two routes are correct. The first is moving to a release that types the `multiagent_20261001` block and the `workflow_run.*` events (1.13.0 or later for Python). The fallback is sending the request through cURL or `ant`, with a reminder left to upgrade.